A subtitle translation service quotes each customer a price before starting a job. Its developer has been sending the whole subtitle file to Claude once as a dry run, only to learn how large the request is, and then sending it again for real.

The Token counting API, part of the Claude API, removes the dry run. It calculates the token count for messages before they are sent to Claude, so the service can assemble the exact message it plans to send, count it, and base the input side of the quote on that number.

Token counting was first added on November 1, 2024. On December 17, 2024, the Token counting API became available without a beta header, so the counting call needs no beta opt-in.